No separate MCP fee applies when a current Paxton customer connects to Paxton from Claude, according to Paxton; MCP, short for Model Context Protocol, is included. The customer signs in with a Paxton account, and the connection relies on that account and on the organization access already attached to it. These terms apply to Paxton Legal Research, Paxton's connector for U.S. legal research in the Claude marketplace.